A support bot on Claude Fable 5.2 that answers in five paragraphs when one would do has a prompting problem. Instructions in the prompt are what change reply length and tone. Turning the model down from `high` to `medium` would do little for the length of those answers. That dial is effort, and what it actually governs is how much the model thinks, how many tool calls it issues, how long each turn lasts, and how many tokens it consumes. Adjust effort and the prompt together when tuning the bot.